**Briefing: What Photos Do and What Words Do in QuickDesign Prompts**

The QuickDesign skill in the anthropics/claude-plugins-community repository gives Claude a division of labor for nano-banana-2 image edits and Seedance 2.0 R2V (reference-to-video) generation. Reference photos, attached with `--reference-image` and addressed as `@Image1`, `@Image2` and so on, carry pixel-accurate identity. Prompt text carries vibe.

**Words are a poor substitute for a product photo.** A verbal description yields a generic item that merely fits the words. For a sneaker, the stitching pattern, sole color, lace weave and brand-specific silhouette are all interpolated, which the skill calls a fail for UGC (user-generated-content style) product ads. Its remedy is to pass the product as `@Image2` with this instruction: "render the held shoe to match @Image2 exactly — replicate textures, stitching, sole color, lace pattern. Do not invent details." The model then copies pixels instead of imagining them.

**Photos are a poor substitute for mood words.** The skill warns against attaching random pretty photos as "style references". Every reference is treated as something to anchor on, not as inspiration.

**In video, product photos act as locks.** Seedance 2.0 reads product anchor references as identity locks for the prop, and they do not dominate the action, according to the skill. It likens them to `audio_urls` for voice continuity, applied to visual identity.

**Some jobs need no extra references.** The skill names three cases for skipping the multi-reference pattern. A pure talking head with no prop needs only the avatar selfie as `@Image1`, since more references add noise. A generic brand mood reference should not be attached. When a subject has only one good photo, tiny, blurry or partial-body shots should not be added as filler.